**`system.message` rejected while the session waits on a tool**

*It normally works fine, but my `system.message` bounces whenever the Claude Managed Agents session is waiting for my custom tool's output. What's going on?*

Your session is idle with `stop_reason: requires_action`, the state in which it is blocked on a `user.custom_tool_result` or `user.tool_confirmation` event. In that state, a `system.message` (the event that appends system-level context) is accepted only when it trails a tool result event in the same request. Sent on its own, or alongside a `user.message`, it is rejected until the pending tool events are resolved.

Either place the tool result first and the `system.message` after it in one `POST /v1/sessions/{id}/events` request, or resolve the pending tool events before sending it. Async tools relax the rule: there it can also follow a `user.message` in the same request.